# Worked example: call order in a Next.js Zoom Video SDK page

This example follows the Zoom plugin's framework-integrations guide, part of a partner-built Claude plugin in Anthropic's knowledge-work-plugins repository, through a Next.js App Router page that uses `@zoom/videosdk`.

For Next.js, the guide offers two ways to keep the SDK client-side: the `'use client'` directive or `dynamic(..., { ssr: false })`. The page `app/video/page.tsx` takes the first route and opens with `'use client';`.

The guide's required setup sequence is create, initialize, join, then fetch the media stream. In the page, the first two steps happen inside a `useEffect`:

```tsx
const zmClient = ZoomVideo.createClient();
await zmClient.init('en-US', 'Global', { patchJsMedia: true });
setClient(zmClient);
```

The last two steps run when the user clicks to join. A signature (a JWT generated server-side by the `/api/signature` route) has already been fetched at this point:

```tsx
await client.join(topic, signature, userName);
const mediaStream = client.getMediaStream();
setStream(mediaStream);
```

Placement matters in that second block. Moving `getMediaStream()` up into the `useEffect`, next to `init`, would break the guide's rule that it be called only once `join()` has been awaited.

For teardown, the guide's pattern for all frameworks has two calls on unmount, leaving the session before destroying the client:

```typescript
await client.leave();
ZoomVideo.destroyClient();
```

The Next.js sample's `useEffect` cleanup shows only `ZoomVideo.destroyClient()`, whereas the guide's Vue sample awaits `leave()` in `onUnmounted` and then destroys the client.